**Q: I'm the admin for our workspace. My understanding is that every employee has to upload each Claude skill by hand. Correct?**

No. Organization-level skills for Claude shipped on December 18, 2025, and they let admins deploy skills workspace-wide. Anthropic's "The Complete Guide to Building Skills for Claude" lists two further properties of this option: automatic updates and centralized management.

Manual installation is the route that the guide, as of January 2026, gives for individual users. They download a skill folder, zip it if needed, and upload it to Claude.ai or place it in the Claude Code skills directory. Workspace-wide deployment by an admin is listed separately from that route.